# Wait or act? Three puzzling states in the Claude Code VS Code extension

Some states in the Claude Code extension for VS Code look like faults but resolve without a repair. These questions sort out which ones.

**My conversation came back after a reload with no messages. Is it lost?**
Its Claude Code process is starting, and messages can stay blank during that time. The same happens when you resume a past conversation. Expect `Starting Claude Code…` or `Waiting for your plugins…` after about a second. The messages arrive once the process is ready, or at the 20-second mark if it needs longer.

**The prompt box is gone and I see `This session is still open somewhere else`. Should I click Open here anyway?**
Not yet. A second Claude Code process has this conversation open, and two places using it can mix up the messages. Confirm first that the other process has ended. If you have the conversation open yourself, act: close it in the other VS Code window, or exit `claude` in its terminal. If you have nothing else open, wait. A process from before the extension restarted usually ends within about 10 minutes.

**A subagent has no Run in background action. Do I need to fix something?**
A subagent is an agent that Claude spawned, and in VS Code most of them don't show this action by default. Open the agent map, which shows the agent each subagent branches from. One that branches from the main agent and lacks the action started in the background. Claude isn't waiting on it, so you can carry on working.